**What are approvals for risky actions good for?**

*Approvals slow my agent down. Which threats justify them, and do they work alone?*

In Claude Managed Agents (beta), approvals for risky actions are a control against two risks, and in each case they sit beside other controls.

Against untrusted input steering the agent, such as a ticket that says to cancel every open order, approvals work with the smallest tool set and with keeping untrusted input away from powerful tools.

Against sandbox code using a credential, such as a script that reads every customer's orders with the agent's key, approvals work with credentials stored in vaults and with limited networking.

Use each group together, since one limit does not replace another, and expect lower risk, not zero risk.